In Anthropic's Claude for Financial Advisors plugin, the account-only systems rules address accounts whose only match in a name search is a non-owner, such as an agent under a power of attorney or a view-only contact. Where the system gives each person's role, Claude is told to list such an account apart from the others. The role goes beside the name in this form: "[name] is [role] on this account, not an owner". The account is never to be presented as the household's own.